The `EnvironmentWorker` class in the Python, TypeScript and Go SDKs has an extra job when a Claude Managed Agents session on a self-hosted environment attaches memory stores: it downloads a working copy of each store into your sandbox and keeps that copy in sync. Its single-item methods `handle_item()`, `handleItem()` and `HandleItem()` do the same. Cloud sessions work differently, since Anthropic mounts a live FUSE filesystem for them. No other SDK performs this mounting, nor does the `ant` CLI worker, and the feature is unavailable on Claude Platform on AWS and Claude Models on Google Cloud (Anthropic managed).